A legal operations specialist wants to know which file holds her team's answers from setup so she can edit it. She has also spotted an older copy in a cache folder and wonders whether it will be lost.

The cold-start-interview skill of the commercial-legal plugin, part of Anthropic's claude-for-legal repository, writes the finished practice profile (the document describing how the team handles contracts) to the config path, creating parent directories as needed:

```
~/.claude/plugins/config/claude-for-legal/commercial-legal/CLAUDE.md
```

The section scaffold comes from the template at `${CLAUDE_PLUGIN_ROOT}/CLAUDE.md`. The older copy is covered too. If a CLAUDE.md exists at the old cache path below but not at the config path, the skill tells Claude to copy it forward to the config path before proceeding:

```
~/.claude/plugins/cache/claude-for-legal/commercial-legal/*/CLAUDE.md
```